An agency ships the same retail support bot, which truncates long chats, to two clients on Amazon Bedrock with Claude Opus 5.5. One client first used Claude there in September 2026 and gets 400s. The other has used Claude on Bedrock far longer and has reported none.

The start date matters. Truncation fails the preserved-thinking check, which requires replayed `thinking` blocks to match the conversation that produced them. On Amazon Bedrock and Google Cloud Vertex AI, for Claude Fable 5.1, Opus 5.5, Sonnet 5.5 and Haiku 5.5 with `prefix_mismatch_behavior` unset, the 400 applies to accounts and projects that first used Claude there on or after August 31, 2026. Earlier ones might or might not get it.

The older client is therefore not exempt. The agency should make the bot append-only or set the field, and otherwise handle both outcomes.